**Q: Reviewing a teammate's Claude Managed Agents config. The MCP server entry has only `name` and `url`. Is that enough?**

It is one field short. An entry in `mcp_servers` has three required fields: `type`, whose value is `"url"`; `name`, which must be unique; and `url`, the MCP (Model Context Protocol) server's endpoint, which uses the Streamable HTTP transport.

While you're reviewing, check the `tools` array as well. Access to a server's tools is granted by an `mcp_toolset` entry, and its `mcp_server_name` has to carry the server's `name`:

```json
{
  "mcp_servers": [
    { "type": "url", "name": "linear", "url": "https://mcp.linear.app/mcp" }
  ],
  "tools": [
    { "type": "mcp_toolset", "mcp_server_name": "linear" }
  ]
}
```

Authentication is absent on purpose, because credentials come from a vault attached at session creation.